**Naming and Organizing Components in a Claude Code Plugin**

A Claude Code plugin is built from components such as commands, agents, skills and hooks, stored as files in directories. Anthropic's GitHub repository anthropics/claude-plugins-official contains a plugin called plugin-dev, and its plugin-structure skill includes a reference file, `component-patterns.md`, on how to arrange those components. The file closes with best practices in five areas: naming, organization, scalability, maintainability and performance. The first two concern decisions an author faces as soon as the first files are created.

The naming advice has three parts. Naming should be consistent, which the reference explains as matching each file name to the purpose of the component. Names should be descriptive, so that they indicate what the component does. Abbreviations should be avoided in favor of full words, for clarity. Agent files shown elsewhere in the reference, such as `code-reviewer.md`, `test-generator.md` and `documentation-writer.md`, fit this advice: each name states a role and spells out its words.

Organization also gets three recommendations. The first is to start simple: use a flat structure, meaning a single directory that holds all the files of one kind, and reorganize when the need arises. A `commands/` directory containing `build.md`, `test.md` and `deploy.md` is an example of a flat structure. The second is to group related items by keeping related components together. The third is to separate concerns, which the reference words as "Don't mix unrelated functionality."

Grouping and separating address the same question from opposite sides. One says which components belong together, and the other says which should stay apart.